**`video wait`: resuming a QuickDesign CLI job**

`wait` is the QuickDesign CLI command that resumes a job started earlier without `--wait`. It re-polls the BFF (QuickDesign's API backend), downloads the result when ready, and prints the same JSON shape that `--wait` would have printed. The job id is captured from the start command's output with `jq -r '.request_id'`.

```bash
JOB=$(quickdesign video generate --provider seedance \
  --image https://cdn/foo.jpg --prompt "..." | jq -r '.request_id')

quickdesign video wait seedance "$JOB" --timeout 1800000 -o ./out.mp4
```